# Design note: an organization-wide skill policy for Claude Code

**Goal.** Stop inline shell commands in developer-supplied skills, keep claude.ai account skills from syncing, and hide one bundled skill from the model. The policy lives in managed settings, the settings an organization deploys.

```json
{
  "disableSkillShellExecution": true,
  "syncClaudeAiSkills": false,
  "skillOverrides": {
    "checkup": "user-invocable-only"
  }
}
```

**Inline shell.** Skills and custom commands can carry shell commands in `` !`...` `` or ` ```! ` blocks, and these can run unless something says otherwise. With the Boolean `disableSkillShellExecution` at `true`, Claude Code substitutes `[shell command execution disabled by policy]` for each command. Five sources are covered: user, project, plugin, synced, and additional-directory. Two are outside the rule, namely bundled skills and skills deployed through managed settings, so the organization's own managed skills keep their inline shell.

**Why managed scope.** Any settings file accepts `disableSkillShellExecution`, but a `true` in managed settings holds even when a user, project, or local file says `false`.

**Account skills.** `syncClaudeAiSkills` set to `false` stops terminal sessions signed in with a claude.ai account from downloading that account's skills. A repository's `.claude/settings.json` was ruled out as a home for it, since the key applies only in user, local, or managed settings and in files passed with `--settings`.

**Alias key.** `checkup` is an alias of the bundled `/doctor` skill. In managed settings, and in files supplied through `--settings`, a `skillOverrides` entry written against a bundled skill's alias also applies to the skill itself. The value `"user-invocable-only"` removes the skill from Claude's view while leaving it typable.